# How to read a `clear_at` error string

When the Claude Messages API rejects a turn-scoped system message, the path at the start of the error shows where to look. A turn-scoped message is a `role: "system"` entry with `clear_at: "next_user_message"`, which the model sees only until a later user message exists. The feature is in beta on models that support mid-conversation system messages, such as Claude Opus 5.6. In the errors below, `3` is the index of the offending entry in `messages`.

**The path ends in `.clear_at`: the field is the problem.**

```text
messages.3.clear_at: Extra inputs are not permitted
messages.3.clear_at: clear_at is only permitted on role 'system' messages
messages.3.clear_at: Input should be 'next_user_message' or 'never'
```

The first line means the beta was not enabled. Send `mid-conversation-system-clear-at-2026-08-21` in the `anthropic-beta` header. Calls through the InvokeModel API on Amazon Bedrock (`bedrock-runtime`) put that value in the request body's `anthropic_beta` array instead. The second line means the field sits on a message of another role. The third means its value is neither of the two accepted strings.

**The path stops at the message: the message carries something it may not.**

```text
messages.3: a turn-scoped system message supports text blocks only (clear_at: 'next_user_message')
messages.3: output_config is not permitted on a turn-scoped system message (clear_at: 'next_user_message')
```

Valid content is a string or one or more `text` blocks.

**The path reaches into `content`: one block is the problem.**

```text
messages.3.content.0: cache_control is not permitted on a turn-scoped system message (clear_at: 'next_user_message')
```

Here the first block of the message has a prompt cache breakpoint. Move it to the last block of the user turn that precedes the message.

All three content errors close with the suffix `(clear_at: 'next_user_message')`, while the three field errors do not.